An engineering manager, Adaeze, is deciding whether her .NET team should lean on an AI assistant for Azure questions. Her worry is confident answers that turn out to be made up or out of date.

The Microsoft Docs plugin for Claude is aimed at that worry. Its marketplace listing says the plugin helps prevent hallucinations, the term for invented answers, by grounding Claude's responses in first-party Microsoft content. First-party here means Microsoft's own official documentation on learn.microsoft.com, to which the plugin connects Claude directly. The listing describes the result as accurate, up-to-date technical information.

The wording of that claim is "helps prevent", and it comes from the listing itself. In practice the grounding comes from the plugin's tools: semantic search across the documentation library, full-page fetching, and code sample search with language filtering.